**`created_by` and `redacted_by`**

`created_by` and `redacted_by` are two fields of a memory version, the record of one change to a memory in the Claude API's beta memory stores. In the example response of Retrieve a Memory Version, each holds an actor object with a `session_id` and a `type` of `"session_actor"`, rather than a plain string:

```json
{
  "created_by": {
    "session_id": "x",
    "type": "session_actor"
  },
  "redacted_by": {
    "session_id": "x",
    "type": "session_actor"
  }
}
```

The other fields of the version are omitted from this excerpt.